"All requests respect your existing permissions and access controls." That statement comes from a Claude marketplace listing for a connector that works on business data. Under that condition, the listing says, a user can create reports, generate forecasts, surface insights and query metrics from their workspace data while staying in Claude. The connector it describes is Pigment, which draws on the user's Pigment workspace.